Three weeks into tuning a fitness-coaching app on the Claude API, nobody on the team can say why the score rose four points, or whether a shorter prompt was already tried and abandoned. The history lives in chat threads and one engineer's memory.

The `/claude-api hillclimb` workflow treats this as a matter of discipline. Hill-climbing is a loop of running a fixed eval (a scored set of test cases), reading failures, changing the codebase and running again. It requires knowing which change produced which effect, and it requires a clean record of what was tried.

The workflow keeps that record on disk. Each round writes its change to `vN/change.*`, and the eval run leaves `vN/results.jsonl` and `vN/summary.json`, where `vN` is that round's folder. Detail goes into `report.html` and `narrative.md`, so the coaching team can trace a score back to its edit.